**Q: There's no `rename` or `move` method that I can spot in the Python SDK for agent memories. What am I missing?**

The update method does that job. For a memory in a Claude Managed Agents memory store (beta), passing a new `path` to update renames or relocates it. Here `mem` is the memory and `store` is the store holding it:

```python
client.beta.memory_stores.memories.update(
    mem.id,
    memory_store_id=store.id,
    path="/archive/2026_q1_formatting.md",
)
```

The call targets the memory by ID, and the `path` argument is the new location. A single update can change `path`, `content`, or both, so you can add a `content` argument to rewrite the text in the same request that moves the memory.